A security engineer is connecting her company's secrets manager to Claude's Slack setup. She has two questions about the reply she gets after uploading a secret: what must she store so that she can update the secret next quarter, and will the reply echo the secret back?

When she adds a credential to a Claude Tag bundle through the Claude Tag API, with `POST /v1/organizations/claude_tag/bundles/$BUNDLE_ID/credentials`, the response holds the credential's `id`. That `id` is needed to change the credential later, for example to rotate the secret by posting to `/v1/organizations/claude_tag/bundles/$BUNDLE_ID/credentials/$CREDENTIAL_ID`, so her integration should record it. The response never contains the secret itself. The API is in beta and available to organizations on a Claude Enterprise plan.